**Q: We're midway through switching everyone from Console logins to Claude Enterprise, and people keep missing my emails. Is there any way to get a note in front of them through Claude Code itself?**

Use `companyAnnouncements` in managed settings. It displays messages to all Claude Code users, and its value is an array of strings, so even a single message goes inside brackets:

```json
{
  "companyAnnouncements": [
    "Run /status to confirm you are signed in to the Enterprise organization."
  ]
}
```

Delivery matters in your situation. Server-managed settings, defined by an Owner or Primary Owner in the Enterprise admin console, arrive only after a user signs in to the organization. Endpoint-managed settings are deployed to devices by IT, but they are ignored whenever server-managed settings deliver any keys.